# Questions developers ask about `read_only` memory stores on their own hosts

A memory store holds memories that persist across Claude Managed Agents sessions. On a self-hosted environment, your worker downloads each attached store into a directory under `/mnt/memory/` and syncs it. These answers cover stores attached with `access: "read_only"`.

**Is the feature generally available?**
No. Memory stores in self-hosted sandboxes are in beta on every model. They are offered on the Claude API through Managed Agents and need the beta header `managed-agents-2026-04-01`.

**What happens when the agent calls `write` or `edit` on a file in the store's directory?**
The tool refuses, and the file is left as it was.

**Can anything in that directory travel back to the store?**
Nothing can. The worker uploads no file from a read-only store's directory, however the file came to differ.

**So the files on disk can never change?**
They can. A shell command run through `bash` is not blocked locally, and neither is a write by a custom tool or an MCP server that you serve from the sandbox. Those edits exist only on the sandbox's disk.

**How long does such an edit last?**
It lasts until one of two events. If that same memory gets a new version in the store, the worker's next sync replaces the file with that version. Otherwise the altered file remains until the worker finishes with the session and removes the directory.

**Does an ordinary sync repair the file?**
A sync overwrites it only when the store holds a new version of that memory. If nobody updates the memory, the local edit stays in place for the rest of the session.